**Which extra settings can a single tool carry?**

A developer of a recipe-planning app wraps Claude tool definitions in her own validation layer. It accepts only a name, a description and a parameter schema, and discards everything else. A colleague adds a setting to the pantry-lookup tool, and the wrapper silently drops it.

The wrapper is narrower than the Claude API. A user-defined tool in the request's `tools` parameter has `name`, `description`, `input_schema` and optionally `input_examples`. Any single tool definition can also carry optional properties, which include:

- `cache_control`
- `strict`
- `defer_loading`
- `allowed_callers`

These four are not necessarily the complete set, so she lets them through and avoids treating her list as final. Client toolsets (the computer use and browser use tools, each one entry declaring fixed member tools) differ: `cache_control` and `allowed_callers` go on the entry, and `defer_loading` is set per member.